**A colleague told me every advisory firm using Claude got a recurring credit through the Claude for Financial Advisors webinar offer. Is that what Anthropic announced?**

No, the announced offer was narrower. Anthropic's page for the webinar "Inside Claude for Financial Advisors" announced a one-time usage credit, not a recurring one. It was for advisory firms that set up a new Claude Enterprise plan, and the deadline given was September 30. The page mentioned the credit as part of the webinar's walkthrough of how Claude for Financial Advisors works and how a firm can get started with it.